**Q: Does the self-hosted Agent Proxy keep Claude Code from sending our source code somewhere it shouldn't go?**

Only to the extent that you narrow what sessions can reach. A session behind the self-hosted Agent Proxy (public beta) can send anything it has read, such as your code or an API response, to any host it can reach. That covers every host allowed by your Claude Tag bundles, the named sets of connectors and allowed domains. Allow only the hosts, methods, and paths that sessions need. Some Anthropic hosts are allowed by default, and you can block requests to them. For blocking based on a request's content, install a request hook, which can block or answer a request before the proxy checks it with Anthropic. Request hooks have limits of their own.